**Q: My Claude Code plugin keeps state in `.claude/my-plugin.local.md`, and I need to change three frontmatter fields in one go. Do I have to rewrite the file three times?**

No, one pass is enough. The plugin-settings skill in the plugin-dev toolkit (anthropics/claude-plugins-official) updates several YAML frontmatter fields with a single `sed` call that carries one `-e` expression per field. The output goes to a temporary file, which then replaces the original with `mv`:

```bash
TEMP_FILE="${FILE}.tmp.$$"

sed -e "s/^iteration: .*/iteration: $NEXT_ITERATION/" \
    -e "s/^pr_number: .*/pr_number: $PR_NUMBER/" \
    -e "s/^status: .*/status: $NEW_STATUS/" \
    "$FILE" > "$TEMP_FILE"

mv "$TEMP_FILE" "$FILE"
```

Here `$FILE` holds the path of the settings file. The skill's parsing guide says to always update settings through a temp file and an atomic move, which prevents corruption.